A curriculum director at a college, Hannah wants teachers' questions to Claude answered from the current course materials site and nothing else, because older sites hold outdated syllabi. She asks the administrator to find the setting where a list of allowed sites can be entered.

The Microsoft 365 connector for Claude has no such setting. Administrators can't limit the connector to specific SharePoint sites. When a teacher asks a question, Claude searches SharePoint across the whole tenant, which is the college's organization in Microsoft Entra, using that teacher's own permissions.

The scope of a search therefore depends on the connected person. If a teacher's Microsoft 365 account can open the old syllabus sites, Claude can reach them on that teacher's behalf. Sites that the teacher's account can't open are also out of Claude's reach.